**Policy that history cannot supply**

Some on-call decisions need a person's answer because past incidents do not contain them. Anthropic's oncall-kit limits these to eight topics, raised one block at a time with nothing else asked. They cover what triggers a page, severity norms, who owns escalations, how to tell a deploy is in progress, escalation timeout with fallback alerting, the format and install mode of alert-rule proposals, a statement of the read-only guarantee, and lifecycle windows with standing reports. Together they make up Phase 2 (Interview) of the `oncall-setup` skill.